A balance that still shows on a Claude account after the paid plan has ended, yet can't be spent, is the expected result for purchased usage credits. Cancelling Claude Pro, Max, or Ultra returns no money for them and does not remove them from the account. They work only alongside an active paid plan, so a subscriber who is leaving can spend usage credits while the plan is still running.